**The "indicative" label on single-run latency results**

"Indicative" is the label for a Claude API latency result that rests on one run. It warns the reader that the figure has no repeats behind it, so the run-to-run noise is unknown. The label belongs to a wider reporting habit: each before-and-after comparison says how many tasks and how many runs stand behind its numbers. A result from forty tasks run once would state both counts and be marked as indicative.